`error.details.error_code` is the response-body field that carries the specific error code when the Claude API's beta Delete Bundle Credential endpoint for Claude Tag fails. Codes such as `credential_read_only` (HTTP 400) and `api_key_scope_missing` (HTTP 403) are values of this field. Beyond its own codes, the endpoint can return the general HTTP errors that any Claude API method can return.